`credential_auth_required` is an error code that the Claude Tag API (beta, Claude Enterprise only) returns with status `400` when a credential update needed the secret and didn't send it. Two kinds of update need the secret. One lets the credential match requests that it didn't match before, such as by adding or replacing a host. The other changes a setting in `auth`, such as `scope` or `token_endpoint`. Include the secret in `auth` for either kind.